Environment variable credentials in Claude Managed Agents (beta) are vault credentials for which code in the sandbox sees a placeholder, while Managed Agents swaps in the real secret in outgoing HTTPS requests to the hosts the credential allows. They are not available with self-hosted sandboxes. Take this limit into account when you decide between a cloud environment and a sandbox on your own infrastructure.